# Worked Example: One Terminal Session with the Rust MCP Chatbot

This walkthrough follows `chat_loop`, the interactive method in the Rust version of the Model Context Protocol (MCP) tutorial "Build an MCP client". Assume an API key is set and the client has connected to an MCP server. It prints `MCP Client Started!`, then `Type your queries or 'quit' to exit.`, then the prompt `Query: `.

**The user presses Enter without typing.** The trimmed input is empty, so the loop skips it and prompts again.

**The user asks a question that needs two rounds of tool calls.** `process_query` contacts the Messages API several times. Each of those requests includes the MCP server's tools, which is what allows Claude to call a tool again in a later turn.

**The next query fails.** The error is displayed and the client stays alive:

```rust
match self.process_query(query).await {
    Ok(response) => println!("\n{}", response),
    Err(err) => println!("\nError: {:#}", err),
}
```

With `{:#}`, every layer of `anyhow` context appears on one line. The `Query: ` prompt follows.

**The user types `QUIT`.** Case is ignored in the comparison, so the loop ends:

```rust
if query.eq_ignore_ascii_case("quit") {
    break;
}
```

Closing standard input would have ended it too, because `read_line` returns 0 at end of file (EOF) and the loop breaks on that value.